Web scraping is one of the capabilities that can be added to Claude in Claude Code by connecting an outside component. Such components are servers built on the Model Context Protocol (MCP), each of which extends what Claude can do. When the need is scraping web content, the existing server to connect is firecrawl-mcp-server.